A user who asks "who should we hire next" or mentions a "reorg" is using wording that triggers a particular skill in Anthropic's human-resources plugin. The phrases "headcount plan", "team structure" and "org planning" trigger it too, and so does a conversation in which the user is thinking through team size, reporting structure or organizational design. The skill that responds to these cues is org-planning, published in the anthropics/knowledge-work-plugins repository on GitHub.